Sam, a DevOps contractor for a Claude Enterprise customer, wants a quick look at the baseline Claude Code configuration from a terminal before writing any automation around it.

One curl command retrieves the default Claude Code managed settings through the Claude Code Managed Settings API, which is in beta and available to Claude Enterprise organizations only:

```bash
curl https://api.anthropic.com/v1/organizations/claude_code/managed_settings/rbac_group_default \
    -H 'anthropic-version: 2026-10-21' \
    -H 'anthropic-beta: ce-claude-code-managed-settings-2026-10-06' \
    -H "Authorization: Bearer $ANTHROPIC_API_KEY"
```

Here `$ANTHROPIC_API_KEY` must hold an organization-level Admin API key with the `read:claude_code_managed_settings` scope. The `anthropic-beta` line is mandatory: leaving it out returns `404`, as does calling from an organization not enabled for the beta. On success, Sam gets JSON with `settings`, `type` and `updated_at`. The `settings` value is what members in no RBAC Group in `rbac_group_order` receive in `rbac_groups` mode.